**I'm generating our `ant apply` files from a build script. Which formats can it emit, and can every resource kind use the same one?**

Almost every kind can. A resource file for `ant apply` (CLI 1.30.0 or later) holds the request body you would send to that kind's create endpoint in the Claude API, written as YAML, JSON or Markdown. Your script could therefore emit JSON for agents, environments, memory stores, deployments and vaults alike; vault files need CLI 1.34.0 or later.

Skills are the exception. A skill is a directory with a `SKILL.md` file at its root, conventionally placed under `skills/`, as in `skills/pr-summary/SKILL.md`. The command uploads that directory as one bundle, so have the script produce a folder for each skill.